A merchandise planner at a shoe retailer, Dana is preparing next season's order. She wants to know which styles come back most often and whether that has been rising over recent months. Her company's store runs on Redo.

Questions like hers fall under redo-analytics, one of two skills in the Redo plugin on the Claude marketplace. The skill is meant for use when a Redo merchant asks for numbers about their store. The examples given are return rates, refunds, exchanges, top returned products, trends over time and a custom report. It also applies when the merchant wants to save, schedule or export.

With the plugin added to Claude, Dana could ask for her top returned products and the trend in return rates over time. Both requests match what redo-analytics is described as handling.